A sticky note on the whiteboard of a warehouse-inventory startup reads: "our key, our cloud, Claude's storage?" The team behind its stock-lookup assistant likes holding its own keys and wonders whether the data Claude stores can work the same way.

Customer-managed encryption keys (CMEK) fit that goal. The startup creates a key in its own AWS KMS, Google Cloud KMS, or Azure Key Vault, and Anthropic uses it to encrypt certain data at rest. Control remains with the startup, which can rotate the key, audit its use, and remove Anthropic's access.

The word "certain" matters. What the key encrypts and what stays under Anthropic's key depends on the Claude product in use. CMEK is also optional and limited to eligible organizations, which turn it on through their Anthropic account team.